To extend an answer that hit the `max_tokens` cap, a developer using the legacy Claude Haiku 4.5 (`claude-haiku-4-5`) can place the truncated text in an assistant message at the end of a second request and let the model carry on from there. This is called prefilling the assistant message. No other model accepts it, and the current Claude models reject it with a 400, which explains why the worked example stays on Claude Haiku 4.5. That example is the Claude Cookbook notebook titled "Sampling responses from Claude beyond the max tokens limit", dated May 8, 2024.